Cache reads make up most of the cost of agentic and coding work, Anthropic said, which is why it described a 60% cut in the price of reading a cached token as significant. That cut came alongside a smaller 20% reduction for input and output tokens. Both changes apply to usage billed by the token on Claude Opus 5.5.